**Asker:** So I pulled an undocumented property out of a Claude API response in Java, and it could be null, true/false or a number. I'd like one label string out of it. What's the tidy way?

**Expert:** Use a visitor, an object with one method per JSON type. In the Anthropic Java SDK the property is a `com.anthropic.core.JsonValue`; call its `accept` method, which returns whatever the matching visitor method returns:

```java
import com.anthropic.core.JsonValue;

JsonValue extra = client.messages().create(params)
    ._additionalProperties().get("secretProperty");

String label = extra.accept(new JsonValue.Visitor<>() {
    @Override
    public String visitNull() { return "empty"; }

    @Override
    public String visitBoolean(boolean value) { return "flag"; }

    @Override
    public String visitNumber(Number value) { return "quantity"; }
});
```

Types you leave unhandled go to `visitDefault`, which throws unless overridden.